**Q: My Zoom App only has to show who's in the current meeting. I assume I need to finish the whole OAuth flow before the SDK gives me any of that. Correct?**

No. Meeting, user and participant information belongs to what the Zoom plugin's Zoom Apps architecture guide calls the contextual data access layer, and the only auth that layer requires is calling `config()`. The frontend uses Zoom Apps SDK APIs from `@zoom/appssdk`, the bridge between the web app and the Zoom client:

```javascript
import zoomSdk from '@zoom/appssdk'
zoomSdk.config({...})
zoomSdk.getMeetingContext()
```

The `{...}` stands for the app's configuration options. OAuth tokens are the requirement of a different layer, the server-side one, in which the backend calls the Zoom REST API for users, meetings and recordings.